The "Share" button in Claude Design controls who else can reach a design. Designs start private to you. To share one, click "Share" and choose who can open it and what they can do. People you share a design with can view it, comment on it, or edit it. Sharing settings can't be changed in the Claude app for iOS and Android, so use Claude on web or desktop for that.